Mei is building an internal form at a publishing house so that editors can request access for their automation bots. She needs to know which two things the form must collect before her backend can put a bot into a Claude Platform workspace.

Her backend calls `POST /v1/organizations/workspaces/{workspace_id}/service_accounts`, the Claude API endpoint that adds a service account to a workspace. Its request body takes two parameters. `service_account_id` is the tagged ID of the service account to add, such as `svac_01SDCCSbTxrXDpWc1phhtcfK`. `workspace_role` is the role to give that account in this workspace.

```json
{
  "service_account_id": "svac_01SDCCSbTxrXDpWc1phhtcfK",
  "workspace_role": "workspace_developer"
}
```

The workspace itself goes in the URL path rather than in the body. The call needs an OAuth access token with the `org:admin` scope; Admin API keys are not accepted.